`/design-critique` is the slash command that runs the design-critique skill in Anthropic's Design plugin (GitHub repository anthropics/knowledge-work-plugins). Its usage line is:

```
/design-critique $ARGUMENTS
```

The argument hint is `<Figma URL, screenshot, or description>`, so any of those three can follow the command. The skill is also triggered without the command, by phrases such as "review this design", "critique this mockup" or "what do you think of this screen?", or when someone shares a Figma link or screenshot for feedback.